With an unclear scope, `/claude-api migrate` holds off on editing and asks a question first. This subcommand of the `claude-api` Agent Skill migrates code to a newer Claude model, and a prompt that names only the target model is one case of unclear scope. The developer then chooses among the entire working directory, a subdirectory and a list of files. Code for the Messages API and code for Claude Managed Agents (beta) get the same question.